**`org_sso_scim_welcome_email_toggled`**

`org_sso_scim_welcome_email_toggled` is a Claude Compliance API activity type recording that the organization's SCIM-provisioned welcome email was toggled. Its required boolean `enabled` says whether the email is enabled after the change. The optional `previous_enabled`, a boolean that may be null, says whether it was enabled beforehand. This excerpt from `GET /v1/compliance/activities`, with other fields omitted, shows the email being turned off:

```json
{
  "type": "org_sso_scim_welcome_email_toggled",
  "enabled": false,
  "previous_enabled": true
}
```